**One list of cloud client classes, please**

*Our company hasn't picked a cloud yet. Which ones can a Ruby app use to reach Claude, and is it all through `Anthropic::Client`?*

The Anthropic Ruby SDK provides a dedicated client class for each cloud platform:

| Platform | Class | Note |
|---|---|---|
| Claude Models on Google Cloud (Google managed) | `Anthropic::VertexClient` | |
| Claude Models on Google Cloud (Anthropic managed) | `Anthropic::GoogleCloudClient` | Beta |
| Amazon Bedrock, `bedrock-mantle` endpoint | `Anthropic::BedrockMantleClient` | |
| Amazon Bedrock, `bedrock-runtime` endpoint | `Anthropic::BedrockClient` | `InvokeModel` API |
| Claude Platform on AWS | `Anthropic::AWSClient` | Beta |
| Microsoft Foundry | `Anthropic::FoundryClient` | |

Google Cloud has two offerings with different classes, and Claude Platform on AWS has its own class apart from the two Bedrock ones.